**Controls and the screen in Binder Gauntlet**

Binder Gauntlet is Anthropic's Claude Code skill for designing and checking de novo miniprotein binders. Its design brief, the prompt that drives a run, asks Claude to generate a few hundred candidates of 50–120 residues with at least two different backbone generators. Two structure predictors then refold each candidate in complex with the target. A candidate passes this screen only when both predictors are confident about the interface and their refolded pose agrees with the design model.

Controls give those numbers a context. After Claude has chosen a binding site and explained the choice, the brief has it run a reference panel through exactly the same screen, ahead of the candidates. The results go to `controls/reference-points.md`, "so every later number has something to be read against."

The recommended panel is a FASTA file with a few sequences, each with its public source. Positives are the natural partner or a known binder, cut from a deposited complex. Negatives come in three kinds: a shuffled positive, one or two unrelated well-folded proteins of similar size, and one or two format-matched binders of other targets. For specificity and cross-reactivity checks, the panel may also include the target's closest human paralogue and the mouse or cynomolgus orthologue.

The positives depend on the structures supplied. The guide says that the target's experimental structures should include complexes with natural partners or existing binders if such complexes exist. They show which surfaces are functional, and they supply the positive controls.

The brief takes about an hour of session time on one local GPU. The guide advises pasting it unchanged on the first run. Later runs change the target lines, constraints and budget but keep the structure.